Before feeding call audio into his loudness meter, Wen, an audio engineer, has to know what format the bytes are in and how many of them arrive each time.

The Zoom Video SDK for Linux delivers raw audio as an `AudioRawData` object, passed to callbacks such as `onMixedAudioRawDataReceived`. The Zoom plugin's Linux guide in anthropics/knowledge-work-plugins notes that `GetBuffer()` returns 16-bit PCM audio. Four more methods describe the data:

```cpp
virtual void onMixedAudioRawDataReceived(AudioRawData* data_) override {
    char* buffer = data_->GetBuffer();       // PCM 16-bit
    unsigned int len = data_->GetBufferLen();
    unsigned int sampleRate = data_->GetSampleRate();
    unsigned int channels = data_->GetChannelNum();
    unsigned long long timestamp = data_->GetTimeStamp();
}
```

Wen gets the buffer's length from `GetBufferLen()`, the sample rate from `GetSampleRate()`, the number of channels from `GetChannelNum()` and the timestamp from `GetTimeStamp()`. His meter can take these values from each object instead of assuming them.